# Timeline of an automatic spend limit raise, as Terraform reports it

In the Anthropic Terraform provider, the `anthropic_effective_spend_limits` data source describes an automatic raise through the `auto_raise` attribute of each row in `items`. That attribute is the `auto_raise` of the limit identified by the row's `spend_limit_id`.

**Without a raise.** `auto_raise` is `null` unless two conditions hold: the row's `source` is the member's own per-user limit (type `user`), and that limit has an automatic raise.

**Approval.** A spend-limit increase request is approved automatically, and the approval sets the limit. The request's tagged ID, in the form `slir_...`, appears in `auto_raise.spend_limit_increase_request_id`.

**Expiry.** `auto_raise.expires_at` is an RFC 3339 datetime marking when the raise expires. That moment is the start of the limit's next period.

**After expiry, before the revert.** The limit holds on to the raised amount until Anthropic reverts it some time later. For this reason `expires_at` can show a datetime that has already passed.

**Revert.** `auto_raise.reverts_to` states what the revert does, in one of two variants:

- The `amount` variant restores the per-user limit that the member had before the raise. Its own `amount` field gives that figure as a non-negative integer decimal string in the minor unit of the limit's `currency`.
- The `inherited` variant removes the limit, so that an inherited limit applies to the member again.